Brand.ai shortened two slow processes in brand management with Claude, according to Anthropic's case study on the company. Creating and rolling out brand guidelines, the documents that set out a brand's standards, went from 24 months to just days. Agency onboarding was accelerated as well, from months to days. Both results are attributed to the AI-powered platform that brand.ai built on the Claude Platform.